**Q: We keep our support tickets and feature requests in a feedback tool. What changes in `/research-synthesis` if that tool is hooked up?**

The skill, part of Anthropic's Design plugin in anthropics/knowledge-work-plugins, has two instructions for that case. They apply if a user feedback connector is connected; the skill file writes it as the placeholder `~~user feedback`, and the plugin's CONNECTORS.md is where you check placeholders and connected tools. First, Claude is told to pull support tickets, feature requests and NPS (Net Promoter Score) responses to supplement the research data you provided. Second, it is told to cross-reference the themes it finds with real user complaints and requests. Both steps depend on the connector being present.